**Which data-handling status covers the agent, session and environment endpoints**

Requests to `/v1/agents`, `/v1/sessions` and `/v1/environments` fall under the data-handling status of Claude Managed Agents, for both HIPAA and zero data retention (ZDR). On HIPAA, that status is not eligible, with no sub-feature exempt. Running sessions in a self-hosted sandbox with memory stores, a beta feature, does not change the HIPAA result. On ZDR, these endpoints are likewise ineligible, apart from self-hosted Managed Agents under Legacy ZDR.